At six each morning, a fleet dispatch system launches dozens of Claude API requests at once, all sharing one long prompt of depot rules. The engineer wants that shared prompt stored before the rush, and has been sending a dummy message a few minutes early in the hope that it helps.

The prompt cache in the Claude API can be pre-warmed, meaning filled ahead of real traffic, so there is a documented route to this goal. Pre-warming rejects some things, however, and the engineer needs to know which before relying on it. Two more pitfalls apply to this system. One is invalidation: edits to a request can affect the cache, so it pays to learn what invalidates it. The other is the timing of concurrent requests, which describes the six o'clock burst. All three topics are covered at `https://platform.claude.com/docs/en/build-with-claude/prompt-caching.md`.